"Do I really have to sit through every question again?" A general counsel asks this after noticing that only one part of her team's setup is out of date. Her team uses the employment-legal plugin in Anthropic's claude-for-legal repository, whose cold-start-interview skill builds a practice profile: the configuration that records the jurisdictional footprint, the hiring and termination review triggers, the high-risk flags and the escalation table.

She does not need to repeat everything. Plain `--redo` runs a full re-interview, but adding a section after the flag re-interviews just that one part:

```
/employment-legal:cold-start-interview --redo <section>
```

Here `<section>` stands for the part of the profile she wants to revisit. The skill's closing note offers one alternative for the same purpose, which is to edit the config file directly at `~/.claude/plugins/config/claude-for-legal/employment-legal/CLAUDE.md`.